Daily vulnerability triaging, health checks and routine tasks can be handled automatically by AI agents working to a schedule, with no delay from waiting on a person. In the Tenable One Exposure Management Platform, the component that lets an autonomous agent fleet operate on such a scheduled cadence is Tenable Hexa AI, and Claude powers it.